A developer who wants Claude to work from up-to-date API details while building on the Messages API or on Claude Managed Agents (beta) needs a way to put that reference material in front of it. Anthropic packages API reference, SDK docs and recommended practices for those two surfaces as an Agent Skill, released as open source. That skill is named `claude-api`.